Vibecode users have built a range of mobile apps with Claude, according to Anthropic's case study. One user made a marketplace app for land sales in Australia, with property listings and full transaction capabilities. Another created a virtual sensory board designed for children with autism or sensory processing needs. Users have also built wellness apps, internal business tools, AI-powered applications, health and fitness trackers, and retail platforms, each a category that the case study says previously required professional development teams.